A developer using an eval to cut the cost of a Claude-powered app works through caching health, model and effort choices, and prompt tuning before thinking about splitting work among several models. That splitting, known as a multi-model topology, comes at the very end as Step 6. It usually should not be attempted, and it is opened only when a preflight on the shape of the task gives a reason to look.